Before a Claude Code plugin is published, its Model Context Protocol (MCP) integration should be tested, and failed connections or failed tool calls should be handled gracefully rather than left without error handling. The two tools named for the testing are `claude --debug` and the `/mcp` command. This advice appears in mcp-integration, a skill in the plugin-dev plugin from the anthropics/claude-plugins-official repository.